**An empty result with a null timestamp**

A query for recent Claude usage or cost can come back with nothing in `data` and a `null` where a timestamp usually sits. In the beta Usage and Cost Analytics API, that pairing means the API has no data available for any portion of the range you asked for. In other responses the timestamp holds a time, and figures past that time are absent or incomplete, as some earlier figures may be. The field is `data_refreshed_at`, and the `/v1/organizations/analytics/usage` and `/v1/organizations/analytics/cost` endpoints always send it.